A string comparison sits at the heart of an event-ticketing company's teardown tool. Its author copied this sentence from a failed project delete on Claude's Compliance API:

```text
The project's organization has compliance settings under which only an API key created in that organization can delete this kind of project. Nothing was deleted.
```

The check catches refused project deletes but misses refused file deletes, which fall into a branch labeled "add more scopes".

Both parts are wrong. This 403 `permission_error`, seen on projects in the new projects experience, comes from the organization's compliance settings, so the key's scopes are not the cause. The file delete also phrases the same refusal in other words, and messages might be reworded over time. The tool should read `error.details.error_code`, which carries `organization_requires_own_api_key` or `organization_compliance_restricted`, and identify each refusal by that value.